Car buyers on a used-vehicle marketplace wait on a spinner while a Claude agent keeps digging for one more review of the model they picked. The developer wants it to wrap up sooner.

Claude Platform has a lever for this with two parts. First, tell the agent that time matters, either in the first `user` message or in the system prompt. Second, show it the elapsed time on every request. Together, the changes make an agent finish sooner and cost less, at some risk to quality. In Anthropic's measurement, a single Claude Opus 5.5 agent at `medium` effort took 47% less time and cost 60% less on the median DRACO research task, and its average score was 4.1 points lower. Savings were smaller on other benchmarks, so the marketplace should check the score on its own tasks before adopting the changes.